**Limiting what an SDK agent is able to do**

An agent built with the Claude Agent SDK acts through tools such as `Read`, `Edit`, `Bash`, `Glob`, and `Grep`, so controlling the agent means controlling how it can use them. When an application calls for stricter limits on the agent's actions, tool access can be locked down. The feature for that job is permissions, one of the areas, along with tools, cost limits, and output, over which the SDK gives programmatic control.